**`permissions.ask`, `permissions.deny`, and `parentSettingsBehavior` beside an allow rule**

`permissions.allow` in Claude Code managed settings lets a named connector tool run without Auto mode classifier review in Claude Desktop on 3P, but a `permissions.ask` or `permissions.deny` rule for the same tool still applies. Keep `parentSettingsBehavior` set to `"merge"` in that file, so that a `toolPolicy` of `"ask"` for the tool, set in `managedMcpServers`, goes on asking:

```json
{
  "parentSettingsBehavior": "merge",
  "permissions": {
    "allow": ["mcp__tickets__create_ticket"]
  }
}
```